**Lost contact with an MCP server doesn't mean the job ended**

When Claude Code loses touch with a Model Context Protocol server or with a long job on it (an MCP task), the job may well be continuing, and Claude Code keeps polling while the problem shows in `/tasks`. It signals the trouble through status messages on the task's `/tasks` entry or closing transcript line, `reconnecting…` being one example. Some of them can outlast the problem: a `300s` timeout message or a configuration message stays displayed after the connection is back, so seeing one doesn't prove contact is still lost.